Three things separate a SaaS subscription from a one-time vendor contract: spending compounds from one renewal to the next, data builds up, and the cost of switching rises each month. That is the account of SaaS risk given by saas-msa-review, the subscription-agreement review skill in the commercial-legal plugin of Anthropic's claude-for-legal GitHub repository, which treats these agreements as having their own risk profile.